**I've been treating `claude_plugin_served_version_updated` in Claude's Compliance API as "an admin picked a version." Is that the only thing it means?**

An admin's choice is only one cause. The activity records that a plugin's served version was updated, and that happens in three ways:

- An administrator or the plugin's owner chose a version.
- A saved or synchronized version became the served version.
- An accepted library submission was published into the plugin.

Creating a version is a separate activity type, `claude_plugin_version_created`. Both types are returned by `GET /v1/compliance/activities` and are valid values for its `activity_types[]` filter.